The general counsel of a drone delivery startup wants to plan how the company approaches disputes over low-altitude flights. Most of her week goes instead to reading court opinions, statutes and law review articles. A developer tried to help by highlighting passages containing "airspace" or "trespass," which only produced more reading.

Claude suits this stage of legal research. It can quickly analyze large volumes of case law, statutes and legal commentary, and from them identify relevant precedents, extract key legal principles and summarize complex legal arguments.

The developer sends the collected materials to Claude with a prompt that names those three outputs and the question being researched. Research can move significantly faster this way. Higher-level analysis and strategy development stay with the legal professional, so the general counsel uses the recovered time to decide what position the startup should take.